**Letting Claude call your tools until it has an answer**

To have Claude work through a task with your tools, start with a Claude API message that makes those tools available. The reply takes one of two forms: a final answer, or a request for one of the tools you defined. In the second case, your own code runs the tool and passes the result back in the next call. This continues while responses carry the stop reason `tool_use`, and it ends on `end_turn` or any other stop reason. These five steps (send, respond, execute, return, repeat) make up the simplest agent loop.